Every Monday, product manager Hye-jin pastes Slack threads, Linear tickets and Notion pages into a Claude conversation so that she can draft a status update. The pasting takes longer than the writing.

All three tools are cloud services that she signs into, and that is the case a remote connector is meant for. A remote connector links Claude to a tool through the web rather than through software on her machine. Slack, Notion, Linear and GitHub are typical examples, and a company's own SaaS product belongs in the same group.

Hye-jin can browse and add remote connectors from the connectors page or the Connectors Directory. After connecting, she has them on every Claude surface: web, mobile, Cowork, Claude Desktop and Claude Code. The alternative, a desktop extension, is intended for tools that run on her computer.